Tomasz maintains a small Python library and has been hand-writing wrapper functions so that his Claude Agent SDK agent can read issues and pull requests. The official GitHub MCP server replaces that work. MCP (Model Context Protocol) is an open-source standard for connecting agents to external systems, and this server provides over 100 GitHub tools. The Claude Cookbook notebook "The observability agent," published September 12, 2025, defines it as a Python dict that launches the server in Docker:

```python
import os
from dotenv import load_dotenv

load_dotenv(override=True)
github_mcp = {
    "github": {
        "command": "docker",
        "args": [
            "run", "-i", "--rm",
            "-e", "GITHUB_PERSONAL_ACCESS_TOKEN",
            "ghcr.io/github/github-mcp-server",
        ],
        "env": {"GITHUB_PERSONAL_ACCESS_TOKEN": os.environ.get("GITHUB_TOKEN")},
    }
}
```

Tomasz passes this dict as `mcp_servers=github_mcp` in `ClaudeAgentOptions`. Docker must be running on his machine, and his `.env` file needs a GitHub Personal Access Token saved as `GITHUB_TOKEN`.